**I'm new to the Anthropic Terraform provider. When a spend limit row is tied to one person, where do I find out which person it is?**

Look at the `user` variant. The `anthropic_effective_spend_limits` data source returns rows in a read-only list called `items`, and each row has a `scope` and a `source`. Both of them include a nested `user` variant, and that variant holds exactly one attribute: `user_id`, a read-only String. The schema describes it as the "Tagged ID of the member the spend limit applies to." The two paths are `items.scope.user.user_id` and `items.source.user.user_id`. Neither path carries a name or an email address; those fields sit under `items.actor.user_actor` instead. The provider is in public beta, so breaking changes are possible.